Settings > Account is the place in Claude where members of a Team or Enterprise organization can check who their Primary Owner is. Each organization has just one Primary Owner, and it may be a service account with no tie to an individual user, so the holder shown there is not always a colleague's personal account.